# What 2026-10-21 means in the chat project usage example

The value `2026-10-21` shows up in the curl example for fetching per-project chat activity from the Claude API:

```bash
curl https://api.anthropic.com/v1/organizations/analytics/apps/chat/projects \
    -H 'anthropic-version: 2026-10-21' \
    -H "Authorization: Bearer $ANTHROPIC_API_KEY"
```

It is a header value and does not pick the day to report on, which is the job of the `date` query parameter. The header it belongs to is `anthropic-version`, which Get Chat Project Usage lists as optional. Calling the endpoint requires a Claude Enterprise plan and a key with the `read:analytics` scope.